**One handler for the web today and WhatsApp later**

A developer plans to launch an agent chat on the web and expects requests for WhatsApp or Teams afterward. Reusing a single handler across those destinations, and across Slack and Discord too, is possible when the platform is set by a replaceable adapter. Among the Claude Managed Agents (beta) samples, the one with this design is the Chat SDK quickstart, a research analyst that starts as a browser chat on Vercel's Chat SDK.